A museum's audio-guide scripts are generated with Claude, and the developer is about to simplify the prompt in the hope of a lower bill. She has no rule for when to stop, and she suspects that a disappointing result would just lead to another rewrite.

A cost-reduction search handles this with a pre-registered falsifier, a condition written down before the cleanup round that would prove the idea wrong. The wording can be direct: "if the cleaned prompt does not come in under a named cost bar, the prompt lever is exhausted here, say so." She picks the bar, runs the cleaned prompt on her eval with the model frozen, and compares. A miss closes the prompt lever with a recorded finding, which keeps the project from spending further edit rounds where they cannot pay off.